Two data handling questions about bulk Claude jobs get the same answer. Does asynchronous processing of Messages requests qualify for zero data retention, abbreviated ZDR? It does not. Does it qualify for HIPAA? Again, it does not. Both answers concern batch processing on Claude Platform, and the endpoint that they apply to is `/v1/messages/batches`, where the Message Batches API accepts groups of requests and handles each one independently.